**Project tags: two beta releases on December 10, 2026**

Project tags classify the usage and cost of a Claude Enterprise organization. On December 10, 2026, the Admin API gained beta support for managing them: listing tag keys, adding values to a tag key's list, and setting tags on claude.ai projects. A second beta arrived that day in the Usage and Cost Analytics API, which could break usage and cost down by claude.ai project and by project tag. That reporting beta was for Claude Enterprise organizations with access to project tags.